Working out which customers can be served with Enterprise Frontier Safeguards (EFS) sometimes has to come ahead of sending links. The situation arises on Claude Platform in the flow where customers apply to Anthropic themselves and the platform sends them application instructions and an enrollment link. A platform makes this check before any links go out when its product is a non-promptable offering.